**Is there a built-in way to score my Claude Code plugin against test cases?**

*I've written a plugin and I test it by poking at it manually. I'd like numbers I can compare from one run to the next.*

Yes. Claude Code 2.1.269 (September 11, 2026) added the `claude plugin eval` command. It runs a plugin's eval suite against Claude Code and gives you scored, reproducible results. The output comes in two forms, JSON and an HTML report, so there is one version for programs to read and one for people. To see the command's usage, run:

```
claude plugin eval --help
```

Because the command arrived in 2.1.269, check your installed version with `claude --version` if it isn't recognized.